Kofi belongs to both a sales channel and a support channel. He taught Claude the sales team's way of summarizing calls, and he is puzzled that Claude summarizes differently over in support.

That is how channel notes work in Claude Tag. Memory notes are what Claude keeps for use in later threads, and channel notes are the kind tied to a single channel: Claude uses them in later threads in that channel only. Each public channel and each private channel has a set of its own. A DM also has its own notes, for that user alone.

If the support team wants the same summary style, Kofi can say so there with `@Claude remember for this channel: …`. A preference he saves in his DM with Claude stays in notes meant only for him.